A Flask route that receives Claude Managed Agents (beta) webhooks should answer 400 when the signature is wrong or the payload is stale, and act only on verified events. With the Python SDK, run `pip install "anthropic[webhooks]"` first, then catch `standardwebhooks.WebhookVerificationError` around the verifying call. The client reads the signing secret from `ANTHROPIC_WEBHOOK_SIGNING_KEY`, and the call that does the checking is `client.beta.webhooks.unwrap()`.

```python
from flask import Flask, request
import anthropic
import standardwebhooks  # pip install "anthropic[webhooks]"

client = anthropic.Anthropic()
app = Flask(__name__)


@app.route("/webhook", methods=["POST"])
def webhook():
    try:
        event = client.beta.webhooks.unwrap(request.get_data(as_text=True), headers=dict(request.headers))
    except standardwebhooks.WebhookVerificationError:
        return "invalid signature", 400

    if event.data.type == "session.status_idled":
        print("session idled:", event.data.id)
    return "", 200
```